A product manager whose company sells AI features is asked why the marketing staff should use the same AI that customers get. She looks for someone in a similar job who has made the argument. Taylor McCaslin, product lead for AI and ML tech at GitLab, did so in Anthropic's Claude Enterprise case study on GitLab.

McCaslin focused on putting Claude's capabilities in the hands of team members across departments, from engineering to marketing. The reasoning, in McCaslin's words: "By using the same Claude models internally that we offer externally, we're better able to build AI solutions that we trust and use ourselves." GitLab offered Claude in its products through the Anthropic API and gave it to its own teams through Claude for Work.